Anthropic's outbound IP addresses are the addresses that a firewall has to admit when Claude Code's Anthropic-hosted features connect to a GitHub Enterprise Server (GHES) instance, which is GitHub hosted and managed by your own organization. From the instance's side, these connections are inbound. If Code Review (automated pull request reviews) or Anthropic-hosted cloud sessions time out against GHES, confirm that the firewall allows inbound connections to the instance from those addresses. GHES support in Claude Code is available on Team and Enterprise plans.